Fetching a single certificate of a tunnel, rather than a list, takes both a tunnel identifier and a certificate identifier in the Claude API's beta organization reference. The two go into the path of a GET request:

```
GET /v1/organizations/tunnels/{tunnel_id}/certificates/{certificate_id}
```

Documented under MCP tunnels and marked deprecated, this endpoint is called Get Tunnel Certificate.